When requests include protected health information (PHI), a platform serving Claude to its customers from Google Cloud must not send them through Enterprise Frontier Safeguards (EFS), which is in beta. That holds even where the platform and its cloud provider have a Business Associate Agreement (BAA) in place. Eligibility is a second question. If the company's BAA is with Anthropic, its organization can't currently get EFS on Claude models on Google Cloud (Google managed).